`enableAllProjectMcpServers` is a Boolean setting in Claude Code. Set to `true`, it approves every MCP (Model Context Protocol) server defined in project `.mcp.json` files, with no prompt. One exception remains: a server named in `disabledMcpjsonServers`, the list of rejected project servers, is still rejected. Choosing to approve all servers in the approval dialog makes Claude Code write this key to `.claude/settings.local.json`.

```json
{
  "enableAllProjectMcpServers": true
}
```